An IT administrator at a school runs a small Windows utility that signs in to Zoom. He wants it to give up when no answer arrives and to stay light on the processor meanwhile. The `WaitForAuthentication` function in the Zoom plugin's Windows SDK example, in Anthropic's knowledge-work-plugins repository, handles both. Its signature sets a default timeout of 30 seconds:

```cpp
bool WaitForAuthentication(int timeoutSeconds = 30)
```

The function loops while `!g_authenticated && !g_exit`. On each pass it pumps Windows messages with `PeekMessage`, `TranslateMessage` and `DispatchMessage` so SDK callbacks can arrive. It then compares the elapsed time with `timeoutSeconds` and returns false with an error message once the limit is reached. Finally it sleeps 100 milliseconds to avoid CPU spinning:

```cpp
std::this_thread::sleep_for(std::chrono::milliseconds(100));
```

When the loop ends without timing out, the function returns `g_authenticated`.